A founder who handles her own sales spends her mornings in one window checking outreach results and in another asking Claude for advice. She wonders whether Claude could work with her outreach account directly, so she doesn't have to describe everything by hand.

Her account is on La Growth Machine (LGM), a multichannel sales outreach platform. The Claude marketplace has a listing for La Growth Machine that offers an extension connecting the platform to Claude. The listing describes its purpose this way: "manage campaigns, leads, audiences and conversations directly from AI." Those four areas cover what she checks each morning. To get it, she opens the La Growth Machine listing in the Claude marketplace and uses its "Add to Claude" link.